**Every field on my fallback entry is a supported one. How can the entry still be rejected?**

*Claude API, `server-side-fallback-2026-07-01` beta.*

```text
the effective fallback request for '{entry}' is invalid with `fallbacks[].{field}` overridden: {reason}
```

Using a supported field name isn't enough. In server-side fallback, an entry's settings are applied to your request, and the result, which the message calls the effective fallback request, has to be valid for that fallback model. This 400 `invalid_request_error` says it isn't.

The message gives you three pointers: `{entry}` is the fallback entry concerned, `{field}` is the setting it overrides, and `{reason}` states what is wrong. Edit that field on the entry as `{reason}` directs, then resend the request.